**Who can script customer-owned storage through an Anthropic SDK**

Before a Java, PHP, Ruby or Rust script can manage an Amazon S3 bucket for customer-owned storage in Enterprise Frontier Safeguards (beta), its credential has to meet two conditions. First, the account behind the credential needs the admin role. Second, the credential must be an access token whose scope is `org:admin`. Both conditions apply to every Admin API request that the script makes during setup, including the later ones that attach the bucket to a workspace.